**I'm testing our client against self-hosted Claude Managed Agents 0.20.0 and two calls that passed on 0.18.0 return 400: a bulk event send and an update that detaches an MCP server. Related?**

They're separate changes from the same release. With 0.20.0, a request was limited to 50 events, and a larger batch returns a `400` error. Split the batch: 120 events need at least three requests.

For the MCP update, removing a server from a session takes two changes made together. Remove the MCP server and its toolset in the same update. If you remove only the server, you get a `400` and the agent keeps its access, so don't treat the failed update as a revocation.